Anthropic's Cyber Verification Program is among the programs that give approved organizations more access. When a team calls Claude from its own cloud account, the program can apply there only if Anthropic knows that the account belongs to the organization, so the organization links the account by proving that it administers it. The link doesn't replace approval, which the organization still needs for the program. It also can't bring the program to a platform that doesn't offer it; the Claude Help Center lists the platforms that do.